`vault_credential.archived` and `vault_credential.deleted` each have two triggers in Claude Managed Agents (beta). The first is direct: someone archives or deletes that single credential. The second comes from the vault, the collection that holds an end user's credentials. Archiving a vault sends `vault.archived` and also one `vault_credential.archived` webhook event per underlying credential. Deleting a vault sends `vault.deleted` and one `vault_credential.deleted` per underlying credential.